**Who can link: the value that blocks everyone**

**Who can link** prevents all linking of a Claude Platform OAuth app (beta) while it reads "only" after the name of the organization that owns the app. Nobody can link in that state, and attempts end with `error=access_denied` and the app's `state` value on the redirect URI. To fix it, open the app's **Settings** tab, select **Any Claude user**, and click **Save changes**.